A city transit office has an agent on Claude Managed Agents sort rider complaints, with several threads running at once. An analyst wants two columns in the monthly report: money spent and billable running time. The developer has been deriving both from token counts and log timestamps, and he doubts the results.

The `session.usage` event supplies both figures alongside the session's cumulative token totals. `list_cost` is an object of the form `{amount, currency}`, rounded to the nearest cent. `active_seconds` is the figure that runtime cost is priced on.

The session's `active_seconds` counts concurrent-thread overlap once. If the bus thread and the rail thread work during the same minute, that minute counts a single time, whereas adding up each thread's log timestamps would count it twice. The developer can read the event from the session stream or the events list, or take the same totals from the session object's `usage` field.